An Enterprise user may still see the classic side panel in the Claude in Chrome browser extension while a user on a Pro, Max, Ultra or Team plan gets a Claude Cowork session in the same place. The reason is that Enterprise organizations must enable the Cowork side panel first. Until that happens, the classic panel stays, governed by the organization's existing settings exactly as before.